Freeing educators to focus on students is the purpose of having a Claude-powered platform take on their administrative tasks. Adeel Khan holds that in this arrangement the teacher's expertise is what makes a difference and AI serves as the assistant, and he says that "AI will never replace a teacher." Anthropic's case study calls the approach "human-in-the-loop" AI assistance and presents it as a commitment of MagicSchool, the K-12 company that Khan founded.